**invoice-chase: retry and fallback after a PayPal 429**

The invoice-chase skill in Anthropic's small-business plugin sets out what Claude should do when a 7-day PayPal query returns a 429 rate limit error. Claude is to retry immediately with a 3-day window, since a narrower window reduces the response payload and usually succeeds. If the retry also returns 429, Claude skips the PayPal cross-reference for that run, flags every customer in the summary table as "PayPal unavailable — verify manually", and proceeds with QuickBooks-only scoring. The caveat must stay visible so the owner knows before approving any sends.